**Structured outputs**

Structured outputs is a Claude Platform feature that controls the shape of Claude's response. The developer provides a JSON schema, which is a description of the structure that a piece of JSON should have, and the feature makes Claude's response follow that schema. The schema comes from the developer, so the application decides the format.